**Q: Say the payroll check turns up several problems. Do I get one "approve all" question at the end?**

You don't. The payroll-prep skill in Anthropic's small-business plugin has Claude walk the owner through the flags one at a time, a flag being an anomaly such as a missed punch or an overtime spike. For each one, Claude covers what was found, what it would mean if left as is, and what you want done. It then records your answer and applies it. The skill specifically rules out batching flags into a single "looks good?" question, on the grounds that each one is a person's pay.